**Q: Can my MCP client's URL-style client ID just be my domain, or a plain http address?**

Neither qualifies under SEP-991, the Model Context Protocol (MCP) proposal created 2025-07-07 that introduced OAuth Client ID Metadata Documents. With this mechanism, the `client_id` is the URL of a JSON file describing your client. The client MUST host that file at an HTTPS URL following the RFC requirements, and the `client_id` URL MUST use the "https" scheme and contain a path component.

So `https://app.example.com/oauth/client-metadata.json` meets both URL rules. A bare domain lacks the path component, and an http address has the wrong scheme. SEP-991 is Final and records the design as accepted; for changes made afterward, consult the current MCP specification.